Before importing a new list of prospects, a user of the Enginy plugin for Claude can preview the matches that AI Finder returns and see the estimated credits, or can search existing records instead. Prospects are found by role, industry, location or buying signal. According to the plugin's marketplace listing, these steps belong to the build-targeted-lead-list skill.